A custom `/heuristic-audit` skill, made in Claude Cowork from a competitive teardown task, carries the team's rubric, its severity scale and its steal/avoid framing for patterns worth stealing and patterns to avoid. The skill can be shared with teammates. Once it is shared, every designer and PM scores competitors the same way, and the quarterly review compares like with like.